Keeping an existing Bedrock project while swapping in another identity for the end customer isn't an option for platforms that offer Enterprise Frontier Safeguards (EFS) with Claude on Amazon Bedrock. After linking, the project stays with the profile it was linked to. The way forward is to run the onboarding steps again, producing a fresh project alongside a fresh profile. This is meant to be rare: ideally an end customer's user profile never changes, and a second change within any 30-day period is to be avoided.